`content_scan.status` reads `processing` in the response to `POST /v1/organizations/plugins` when content scanning is on, and the verdict arrives asynchronously. At that point the scan object looks like this:

```json
"content_scan": { "status": "processing", "assessment": null, "reason": null }
```

The same response from this Claude Enterprise Plugins API call already includes the plugin's `name`, `display_name`, `description`, and `manifest_version`, all of which are taken from the files that were uploaded.